Formal review is one of three supervision models available in Anthropic's Claude for Law School Clinics plugin. A professor who enables it needs a way to see which student work is pending and to approve, edit or return each item. The plugin provides that through `/supervisor-review-queue`, an optional command that comes into play only if formal review has been switched on for the clinic.